**Q: Am I right that the Anthropic Python SDK hides the HTTP layer, so I'd have to hand-roll the request to see what headers Claude's API sent back?**

A: You can stay inside the SDK. Insert `.with_raw_response` between `client.messages` and `create`, and the call gives you access to raw headers and other response metadata. The request arguments are the ones you already use.

```python
import anthropic

client = anthropic.Anthropic()
raw = client.messages.with_raw_response.create(
    model="claude-opus-5-6",
    max_tokens=1024,
    messages=[{"role": "user", "content": "Hello"}],
)
print(raw.headers.get("request-id"))
```

Headers are read by name through `raw.headers.get(...)`. When the reply itself is needed too, `raw.parse()` returns the `Message`. If the request ID is the only header you care about, there is a shorter route: ordinary response objects expose it as the public `_request_id` property.